Someone who wants a Claude subscription that also provides some credit toward Claude API calls each month has three plans to look at. The Max, Ultra, and Team plans all include monthly credits for the Claude API. For organizations on Team, those credits are pooled across the plan's seats into one balance with a $500 monthly cap.